Twenty-eight days is the stated upper length of time that encrypted prompts, responses, and model reasoning are retained in a customer's bucket on Claude Models on Google Cloud (Anthropic managed). The count runs from the moment the request is sent. In the vocabulary of Enterprise Frontier Safeguards (EFS), currently in beta, the encrypted content is Sealed Safety Data and the limited time it stays is the retention period.